**Update Bundle Repositories (Claude Tag, beta Organization API)**

Update Bundle Repositories replaces the GitHub repositories that a Claude Tag Bundle grants Claude access to. There are two lists, one for write access and one for read-only access.

```
POST /v1/organizations/claude_tag/bundles/{bundle_id}/repositories
```

In this endpoint of Anthropic's beta Organization API, a list left out of the request is unchanged, and null or an empty list clears it. Moving a repository from one list to the other requires sending both lists. An entry that the list does not already hold must be available to the organization.